Moving from a defined workflow improvement to daily use takes working materials, and Claude can produce them in Claude.ai on request. A nonprofit receives prompts it can start using right away, helpful template files, instructions for connecting tools through particular MCP connections, and a guide that walks through setup one step at a time. In Claude Academy's workflow improvement planner, this request is named "Create implementation materials."